**Q: I hit Cancel on the permission screen when attaching an iOS simulator in Claude Code Desktop, and now I've changed my mind. How do I hand the device over to Claude?**

A: Click **Let Claude use it** in the iOS Simulator pane. That gives Claude access to the device you attached for your own taps. With access, Claude can receive screenshots and app debugging data, and the screenshots are sent to Anthropic, so avoid signing in to real accounts on that device.

The pane is a public beta on macOS, available on Pro, Max, Ultra, Team, and Enterprise plans. It's not available in Enterprise organizations with a HIPAA configuration enabled or through a third-party provider.